**The validation limit shared by two endpoints**

The marketplace validation limit in the Claude Enterprise Plugins API is 10 requests per minute, counted across both validation endpoints, `validate_repository` and `validate_archive`. It applies in addition to the 300-per-minute read limit, and the server checks both before reading the request body. On a validation response, the `anthropic-ratelimit-requests-*` headers describe the 10-per-minute limit. A `429` is the exception: its headers describe whichever limit refused the request.